The prototype that Samuel built for a bootcamp project now needs somewhere to keep its data. He wants a relational database and a simple store for keys and values, both on Render, and he wonders whether an AI app can set them up for him.

It can, through Render's official MCP server, which the Claude marketplace lists as the Render connector. The server provisions two kinds of data instances: Render Postgres and Key Value. Each has a tool to create, get and list:

```
create_postgres
get_postgres
list_postgres_instances
create_key_value
get_key_value
list_key_value
```

Samuel can ask in natural language for a new Render Postgres instance and a new Key Value instance, which match `create_postgres` and `create_key_value`. Both are provisioned within the Render workspace that he has chosen.